**Per-user activity for one day in the Claude API**

To see what individual members of an organization did on a particular day, the Claude API's Analytics endpoints offer a per-user breakdown. Results come back with cursor-based pagination, so a client reads them page by page. This per-user, per-day data is served by the List User Activity endpoint:

```http
GET /v1/organizations/analytics/users
```